Priya maintains an open source gateway library and is deciding whether to keep a configuration flag that lets servers remember each connected client. Her instinct is to leave it in, switched off by default, since load balancers no longer seem to be a problem.

The Model Context Protocol (MCP) weighed that same option and rejected it. SEP-2567, "Sessionless MCP via Explicit State Handles" (created 2026-03-11, status Final), removes protocol-level sessions entirely instead of keeping them as an opt-in capability. It does so even though SEP-2575 already makes MCP work behind load balancers and without sticky routing by removing the `initialize` handshake. Cross-call state moves to explicit handles: IDs that a tool returns and later calls take as arguments. Priya should design around handles and drop the flag. SEP-2567 records the design as accepted, so the current MCP specification holds the authoritative requirements.